**Worked example: pricing a report job on Claude Opus 4.6**

A team wants Claude Opus 4.6 to turn a collection of text and scanned charts into long written reports. The input types fit, since Claude Opus 4.6 accepts text and images and returns text. The whole job comes to 10 million input tokens and 2 million output tokens, spread over many requests.

*Synchronous Messages API.* Base prices for Claude Opus 4.6 are $5 per million input tokens and $25 per million output tokens.

- Input: 10 × $5 = $50
- Output: 2 × $25 = $50
- Total: $100

*Message Batches API.* Batch requests are discounted by 50% on input and on output alike.

- Input: 10 × $2.50 = $25
- Output: 2 × $12.50 = $25
- Total: $50

*Checking the limits.* Each request has to fit the model's 1M-token context window. Output length is the tighter constraint here, because a few reports are expected to run to about 200K tokens. A synchronous Messages API call to Claude Opus 4.6 stops at 128K output tokens, which is too short for those reports.

The Message Batches API offers a higher ceiling in beta. Sending the beta header `output-300k-2026-03-24` lets Claude Opus 4.6 produce up to 300K output tokens in a batch request. A 200K-token report fits under that limit, and at the batch output rate of $12.50 per million tokens its output costs $2.50.

The team therefore submits the job through the Message Batches API with that beta header, which halves the bill to $50 and accommodates the longest reports.